**`external_key_id` and validation at attachment**

`external_key_id` is the Workspace field that references a customer-managed encryption key (CMEK), and it is listed among the attributes of the `anthropic_workspace` data source in the Anthropic Terraform provider. On Claude Platform on AWS, the key is validated against the Workspace at the moment it is attached through this field. As a result, a key-policy problem is reported as an error on that request.